**Q: Does the Crossbeam plugin for Claude have just one tool for the partner wishlist? I only noticed get_partner_wishlist.**

There are three tools with "wishlist" in their names, not one. Besides `get_partner_wishlist`, the Crossbeam plugin in the Claude marketplace lists two that concern invites:

```
invite_wishlist_companies
open_wishlist_invite_picker
```

These two are easy to miss because they don't start with "get" or "find" like most of the plugin's 16 tools. One more tool falls outside those two prefixes as well: `search_crossbeam_knowledge`, the only Crossbeam tool whose name begins with "search". Together, those three account for every tool in the plugin that isn't a "get" or "find" tool.